Skill support in Claude Managed Agents (beta) covers these Claude 5-generation models, where skills are reusable, filesystem-based expertise for agents:

- Fable: `claude-fable-5-2`, `claude-fable-5-1`, `claude-fable-5`
- Mythos: `claude-mythos-5-2`, `claude-mythos-5-1`, `claude-mythos-5`
- Opus: `claude-opus-5-6`, `claude-opus-5-5`, `claude-opus-5`
- Sonnet: `claude-sonnet-5-6`, `claude-sonnet-5-5`, `claude-sonnet-5`
- Haiku: `claude-haiku-5-5`

Beyond those thirteen, `claude-mythos-preview` is supported too. Several Claude 4-generation models are also on the supported list.